Harvest is over, and an orchard cooperative wants its irrigation-planning automation switched off. Two things are live: an agent job that fires on a timetable, and one long run that is still working through sensor logs. The developer is looking for a single off switch.

With Claude Managed Agents on Claude Models on Google Cloud (Anthropic managed), each needs its own action.

The timetabled job is a scheduled deployment, a beta feature. It is stopped by pausing, updating or archiving it.

The long run is a running session. It is stopped by sending it a `user.interrupt` event. The developer must not follow that with a `user.message` event, and should wait for the session's status to become `idle` before archiving or deleting it.

Revoking the creator's Google Cloud access stops neither one, because access is checked only at creation.